Seven weeks are left on the credential behind a construction-estimating tool's takeoff agents, and the developer wants the exact commands for a maintenance ticket.

In a Kubernetes install of self-hosted Claude Managed Agents, the environment key that the Helm charts created is renewed with two commands. Run them from the top directory of the installed release's archive, at least once in the key's last 60 days:

```bash
helm upgrade cma-server kubernetes/server/chart --namespace cma-server -f cma-server-values.yaml --wait
kubectl -n cma rollout restart deployment/cma-dispatcher
```

The upgrade of the server chart stores a new key in the Secret, provided the key expires within 60 days, which holds at seven weeks. The restart then makes the dispatcher, which polls the server for work and assigns sandbox pods, read that new key. Both commands belong in the ticket. They don't cover keys that the team created by hand.